**Logging Claude Tag Bundle removals: store `id` or `bundle_target_id` from the response?**

Either one works, because both fields carry the same value. When you detach a Bundle from a Slack channel or workspace, you delete its Bundle target, which is the record of that single attachment. The Claude Tag API (beta, Claude Enterprise organizations only) confirms the deletion like this:

```json
{
  "type": "bundle_target_deleted",
  "bundle_target_id": "btgt_011CZkZpBv9yQd6wKhAr8MnU1CZkZwPd5fSj8tMxUr3ZcH",
  "id": "btgt_011CZkZpBv9yQd6wKhAr8MnU1CZkZwPd5fSj8tMxUr3ZcH"
}
```

The `type` of `bundle_target_deleted` marks a successful detach. Both IDs identify the target, and this confirmation doesn't include the Bundle's own `capp_` ID. If your log should record which Bundle was removed, write down the `bundle_id` that you sent in the request.